An organization's project tag keys can be looked up one at a time or listed. With a key's ID in hand, GET /v1/organizations/apps/project_tag_keys/{project_tag_key_id} gives a `BetaProjectTagKey`. Without an ID, GET /v1/organizations/apps/project_tag_keys gives a `BetaProjectTagKeysPageCursor`. Anthropic's TypeScript SDK nests these beta reads under `apps`, as `client.beta.organization.apps.projectTagKeys.retrieve` for the single key and `client.beta.organization.apps.projectTagKeys.list` for the listing.

```ts
client.beta.organization.apps.projectTagKeys.retrieve(projectTagKeyID, { ...params })
// -> BetaProjectTagKey
client.beta.organization.apps.projectTagKeys.list({ ...params })
// -> BetaProjectTagKeysPageCursor
```